**How to call structured outputs from a shell: cURL or the `ant` CLI**

Structured outputs constrain Claude's reply to a JSON schema that travels with the request. Two shell routes reach the Claude API without an SDK, and both place the schema in `output_config.format` with the type `json_schema`.

With cURL, post to the Messages endpoint and set three headers:

```bash
curl https://api.anthropic.com/v1/messages \
  -H "content-type: application/json" \
  -H "Authorization: Bearer $(ant auth print-credentials --access-token)" \
  -H "anthropic-version: 2026-10-21" \
  -d '{
    "model": "claude-opus-5-6",
    "max_tokens": 1024,
    "messages": [{"role": "user", "content": "Extract the name: John Smith wants a demo."}],
    "output_config": {
      "format": {
        "type": "json_schema",
        "schema": {
          "type": "object",
          "properties": {"name": {"type": "string"}},
          "required": ["name"],
          "additionalProperties": false
        }
      }
    }
  }'
```

The `ant auth print-credentials --access-token` substitution supplies the access token from your CLI sign-in. A workload such as a CI job gets its token from Workload Identity Federation instead. Holders of a Developer API key can send that key in place of the token.

With the `ant` CLI, the same body is written in YAML and fed to `ant messages create` as a heredoc:

```bash
ant messages create <<'YAML'
model: claude-opus-5-6
max_tokens: 1024
messages:
  - role: user
    content: "Extract the name: John Smith wants a demo."
output_config:
  format:
    type: json_schema
    schema:
      type: object
      properties:
        name: {type: string}
      required: [name]
      additionalProperties: false
YAML
```

The field names are identical in both forms: `model`, `max_tokens`, `messages` and `output_config`. Either way, look for the resulting JSON in the text content block of the response.